If only Messages API requests need tracing, both Google Cloud offerings of Claude will do, since each supports OpenTelemetry tracing of that API on all models. The need to trace Managed Agents sessions is what separates them. Claude Models on Google Cloud (Google managed) lists nothing beyond the Messages API, which leaves one offering with tracing for both APIs: Claude Models on Google Cloud (Anthropic managed).